**Which packages do the streaming classes live in for the Claude Java SDK? I keep guessing wrong on the imports.**

The four streaming-related classes are spread over three packages:

```java
import com.anthropic.core.http.StreamResponse;
import com.anthropic.helpers.MessageAccumulator;
import com.anthropic.models.messages.Message;
import com.anthropic.models.messages.RawMessageStreamEvent;
```

`StreamResponse`, in `com.anthropic.core.http`, is what `client.messages().createStreaming(params)` returns. `RawMessageStreamEvent`, in `com.anthropic.models.messages`, is the type of each event in that stream, so the full return type is `StreamResponse<RawMessageStreamEvent>`. `MessageAccumulator` collects those events into the final message and sits in `com.anthropic.helpers`, apart from the message types. `Message`, also in `com.anthropic.models.messages`, is the finished object that `accumulator.message()` gives you after the stream has been read to its end.